Why would a prompt cache break when none of the earlier messages in a Claude Messages API conversation were edited? The rendered prompt depends on more than the message text. One request setting helps shape it, and altering that setting between turns can cost the conversation some or all of its cached content. The setting is top-level effort. Its per-message counterpart keeps the cache, though only on the models and `thinking` settings that accept it.